**Q: My understanding is that in the corporate-legal plugin's `/tabular-review` skill, a wrongly quoted answer counts as worse than a cell that admits uncertainty. True?**

That's correct. The skill, part of the anthropics/claude-for-legal repository, ranks a cell with `state: answered` and a quote that doesn't match the document as a higher-severity failure than a cell marked `unclear` (something is there but can't be confidently classified) or `needs_review` (a human must make the call). The reason it gives is that the mismatched cell misrepresents the evidence trail: it presents an answer as supported by text that isn't actually there as quoted. For that reason the skill tells Claude, when normalizing the table, to "Downgrade aggressively."